The `anthropics/claude-agent-sdk-typescript` repository on GitHub is where Anthropic takes feedback on the TypeScript Claude Agent SDK. Developers file a GitHub issue there for either of two purposes: to report a bug or to request a feature. The issues page is at https://github.com/anthropics/claude-agent-sdk-typescript/issues.